**Worked example: tracing a legacy app's requirements to Anthropic Ruby SDK 0.1.0-alpha.1**

A developer inherits a Ruby service that sends PDF reports to Claude and wants to know which release of the Anthropic Ruby SDK (anthropic-sdk-ruby) introduced the features it depends on. Each requirement is matched to the release history below.

*The service sends PDFs and chart images by URL.* PDF support and URL source blocks for images and PDFs were both added in 0.1.0-alpha.1, released on 2025-04-08.

*It counts tokens in a message and uses citations.* Message token counting and citations came in that same version.

*It calls claude-3.7 with thinking.* The release added claude-3.7 along with thinking support. It also added a new Haiku model.

*One code path turns tool calls off.* Support for disabling tool calls was part of 0.1.0-alpha.1. The `computer-use-2024-10-22` beta arrived there too; it was a beta, so the developer records it separately from the other features.

*It sets its own timeouts.* Configurable client timeouts date from this release. The developer had noticed an `X-Stainless-Read-Timeout` header in captured requests, and the explanation is that the SDK client began sending it in 0.1.0-alpha.1.

*It runs requests concurrently.* Enum classes became thread safe in that version, and HTTP requests that overlap inside one Fiber (Ruby's cooperative concurrency primitive) became supported.

Every requirement traces back to 0.1.0-alpha.1, an alpha release. Later versions changed other things the developer should check before upgrading; for example, 1.3.0 (2025-07-28) removed older deprecated models.